A web developer for a public library wants visitors to read newsletters, which exist as PDFs, inside the library's web page. He needs a JavaScript library that renders them in the browser.

The PDF skill reference in Anthropic's anthropics/skills repository lists pdfjs-dist for this. It is the package of PDF.js, Mozilla's JavaScript library for rendering PDFs in the browser, and it is under the Apache license. Setup in the reference's rendering example takes two statements:

```javascript
import * as pdfjsLib from 'pdfjs-dist';

// Configure worker (important for performance)
pdfjsLib.GlobalWorkerOptions.workerSrc = './pdf.worker.js';
```

The first line imports the package under the name `pdfjsLib`. The second configures the worker by setting `GlobalWorkerOptions.workerSrc` to a script path, here `'./pdf.worker.js'`. The reference marks that step as important for performance and places it before any PDF is loaded.